**Fully removing Claude from a personal Microsoft account**

Removing Claude completely from a personal Microsoft account takes action in two places. The permission you originally gave lives in your Microsoft account and stays active until you remove it on Microsoft's side. Stopping Claude from reading or changing the account happens in Claude itself, where you locate the Microsoft 365 connector among your connected services and use its "Disconnect" button.